A developer of a warehouse-inventory agent plans to bring it back online and immediately send "don't change any stock counts" as the first message. That instruction may arrive too late.

On a self-hosted Claude Managed Agents server, a session can have an unfinished turn: its last model call failed or came back empty. The next message after unpausing can make the server repeat that call, and the agent can then call tools before it reads the new message. A late or repeated tool result can restart a failed model call as well.

Archiving the session prevents both paths, though it is irreversible. To keep the session, the developer holds back the applications and the team's own workers, unpauses, and ends those turns as an administrator by sending `user.interrupt` events and checking status. Applications and workers restart only after the last session is handled.